The client-letter skill in Anthropic's legal-clinic plugin (claude-for-legal repository) instructs Claude on what to do when a letter template includes a legal term that the client might not know. The term is to be explained the first time it appears. The skill gives this example: "We filed your 'answer' — that's the document that tells the court your side of the story." The instruction is part of the skill's plain-language check.